**During a session, my Claude Managed Agent wrote a new skill into the mounted repo's `.claude/skills` directory, but it isn't loaded as a skill. Bug?**

No, that's the expected timing. Mounting a GitHub repository with a `github_repository` resource loads the skills stored in the repository's root `.claude/skills` directory, but discovery happens once per session, using the repository state that was checked out at session start. A skill added afterwards isn't part of that state. For it to load, it has to be in the branch or commit that a new session checks out.

Two other conditions apply. The directory must be `.claude/skills` at the root of the repository, and this loading happens in cloud sandboxes only, so a self-hosted sandbox doesn't get it.